**Questions and answers about "Claude on call"**

*What is it, and who wrote it?*
"Claude on call: How Claude Tag serves as Anthropic's first responder for CI/CD failures" is an Anthropic article dated August 18, 2026. Its author, Sachin Malhotra, is an engineer on the Continuous Integration (CI) team, and the subject is the agent he built to power CI incident response at Anthropic. The agent runs on Claude Tag, which adds Claude to Slack channels.

*What does an incident look like with the agent in place?*
In Malhotra's example, a colleague reported at 10pm that roughly 44 tests on a new service weren't firing. Claude traced the disappearance to a feature flag turned on that morning and found it safe to revert. Malhotra asked the colleague to revert it, and Claude confirmed on Slack 3 minutes later that the skip rules were gone and the error rate had returned to baseline.

*Which detection problems did the team have before?*
Malhotra named two. Perfect alert rules and thresholds are hard for humans to set, particularly without enough data on traffic patterns, and vetting every alert causes fatigue. To address the first, Claude analyzes a new service's data and incoming alerts for the first few days, proposing additional rules and fine-tuning overly broad or narrow ones.

*What does another team need in order to build one?*
It needs a Claude Team or Claude Enterprise plan. The organization owner adds Claude to the on-call Slack channel via Claude Tag, helps connect the appropriate connectors and GitHub repo, and sets up Claude Code Remote. Claude is then added to the incident channel and told to monitor for incidents and immediately triage.